A company whose organization is on the claude.ai Team plan can't make Admin API calls with that organization. What opens access is having a Claude Console organization: Admin API endpoints can be used with it. The same rule governs programmatic Claude Code usage reporting, because the Claude Code Analytics API is one of the endpoints that make up the Admin API.